Streamable HTTP is the MCP (Model Context Protocol) transport that a server should support when it is used with Claude Managed Agents (beta). The SSE transport is deprecated, yet it is not shut out. A server whose only transport is SSE continues to work with Managed Agents, because an automatic fallback handles the connection.